`JsonValue.from(...)` converts Java collections into JSON structures in the Anthropic Java SDK for the Claude API. Given a `List`, it yields a JSON array, and given a `Map`, it yields a JSON object:

```java
// ["Hello", "World"]
JsonValue arrayValue = JsonValue.from(List.of("Hello", "World"));

// { "a": 1, "b": 2 }
JsonValue objectValue = JsonValue.from(Map.of("a", 1, "b", 2));
```

Nesting can go arbitrarily deep. Placing lists inside a map, as in `JsonValue.from(Map.of("a", List.of(1, 2), "b", List.of(3, 4)))`, produces `{ "a": [1, 2], "b": [3, 4] }`.